**Questions PHP developers ask before their first Claude Managed Agents call**

*Which packages do I need?*
You need two: the Anthropic PHP SDK and the Guzzle HTTP library. One Composer command adds both:

```bash
composer require "anthropic-ai/sdk" "guzzlehttp/guzzle"
```

*Does the SDK version matter?*
It matters if you are following Anthropic's PHP examples for Managed Agents, which are written for SDK 1.0.0 or later. Those examples build typed parameter objects through static `::with()` methods. Releases before 1.0.0 expect a `type:` argument on most of those calls, so example code pasted into an older project lacks an argument that the older SDK requires.

*Where does my API key go?*
For local development, it should stay out of the code. Construct the client with no arguments:

```php
use Anthropic\Client;

$client = new Client();
```

Called this way, `Anthropic\Client` finds credentials in the environment. It can use the `ANTHROPIC_API_KEY` variable, the `ANTHROPIC_AUTH_TOKEN` variable, or a profile created by running `ant auth login` with the Anthropic CLI (`ant`).

*I already signed in with `ant auth login`. Must I export a key too?*
A login profile is one of the three places the no-argument constructor draws credentials from, so `new Client()` can work from the profile.

*Can I hand the client a key directly?*
Yes, through the named argument `apiKey`:

```php
$client = new Client(apiKey: 'your-api-key');
```

Keep this form for cases where one specific key has to be injected. It is not the default, and a hardcoded key is what the no-argument form helps you avoid.

*Where are the Managed Agents methods once I have a client?*
They sit under the client's `beta` property, as in `$client->beta->agents`, `$client->beta->environments` and `$client->beta->sessions`.